What is specific to Unreal and what follows native reference semantics are two different kinds of behavior in a Zoom Meeting SDK integration built in Unreal, and they should always be kept apart. The first is wrapper behavior, from the layer that performs method adaptation for Blueprint/C++. The second is core SDK behavior, from the Meeting SDK itself. The partner-built Zoom plugin for Claude, in anthropics/knowledge-work-plugins on GitHub, presents this separation under the heading "Key Concept" in the Unreal Architecture page of its Meeting SDK skill.